**Q: Does math-proof siege follow a fixed schedule, where early rounds must explore and later ones must narrow down?**

A: No. That pattern is described as usual, and the choice belongs to the judge each round. The `/math-proof:siege` plan brief says early rounds usually explore, with varied independent reformulations and approaches, while later rounds usually exploit, with focused attempts and verification of key steps. The judge, the sub-agent that plans the rounds, records its decision at the end of the running summary by naming where the next round should concentrate. The brief lists four directions: sharpening the strongest partial result, closing the most load-bearing open gap, verifying something the attempt now depends on, or abandoning a dead line for a fresh lens.